**Q: I've been assuming that raw audio from the Zoom Meeting SDK is always mono, so I can skip checking the channel count. Is that safe?**

No. According to the Linux transcription bot guide in the Zoom plugin for Claude (anthropics/knowledge-work-plugins), `GetChannelNum()` on an `AudioRawData` object returns 1 for mono or 2 for stereo, so read the value from the object. `AudioRawData` is what the SDK passes to the audio callbacks, and the guide's example uses four of its getters:

- `GetSampleRate()` returns the sample rate, typically 32000 Hz.
- `GetChannelNum()` returns 1 (mono) or 2 (stereo).
- `GetBufferLen()` returns the length of the buffer.
- `GetBuffer()` returns a `char*` to the audio data.

The guide calls 32000 Hz typical rather than fixed, and its example reads the rate from each object.